**A code reviewer blocked my PR for putting a token in the `provider "anthropic"` block.** The repo is private and it's a short-term fix. Are they being overly strict?

Your reviewer is right, and the repository's visibility isn't the only exposure. Whatever you write in the Anthropic Terraform provider block also ends up in Terraform plan files, so a key or token placed there gets copied into those files too. Keep API keys and tokens out of the block entirely.

Supply the Claude API credential from outside the configuration instead. At a terminal, run `ant auth login`. In a pipeline, use a Workload Identity Federation profile. If you need the block to select a specific credential, set its `profile` argument to the profile's name rather than pasting the secret.